**Why `DELETE` still reaches a host limited to `GET` in Claude Tag**

A `DELETE` request can go through to a host even though a Bundle permits only `GET` and `HEAD` there in one of its domain entries. That happens when a credential or a second allow entry matches the request. The technique itself is right: name the host in an allow entry and list the wanted methods in `methods`.

```json
{
  "match": {"hosts": ["docs.example.com"], "methods": ["GET", "HEAD"]},
  "action": {"type": "allow"}
}
```

This body is for the Claude Tag API (Claude Enterprise only, beta).